**When someone clicks a button in my Zoom chatbot's message, Zoom tells me who clicked and which button it was, correct?**

Correct. Zoom Team Chat fires the `interactive_message_actions` webhook when a user clicks a button in a chatbot message. According to the Team Chat webhook guide in the partner-built Zoom plugin for Claude, the payload includes `accountId`, `toJid`, `messageId` and `userName`, plus an `actionItem` object holding the button's `text` and `value`. `userName` gives the person's name, and `actionItem` describes the button. The guide's sample for an "Approve" button looks like this:

```javascript
{
  "event": "interactive_message_actions",
  "payload": {
    "accountId": "...",
    "toJid": "...",
    "actionItem": {
      "text": "Approve",
      "value": "approve"  // This is what you check
    },
    "messageId": "...",
    "userName": "John Doe"
  }
}
```